**Q: Is there a Claude plugin for onchain data? I'd like to ask Claude blockchain questions and get queries and charts back.**

A: Yes. Allium is a plugin listed in the Claude marketplace that queries blockchain data, and its listing puts the coverage at 135+ chains. According to that listing, the plugin lets users do three kinds of work. They can search schemas to see how the data is organized, run SQL against the data, and build Allium Explorer queries, charts and dashboards. That covers both parts of your request: SQL for the queries, and Explorer charts and dashboards for presenting the results. The marketplace page for Allium has an "Add to Claude" link.